**We moved a developer to a new group this morning, and the usage dashboard still counts her open Claude Code session under the old one. Is the gateway ignoring the change?**

The likely cause is which copy of `user.groups` your dashboard reads. Claude Code terminal sessions signed in through the Claude apps gateway record `user.groups` in two places: on the OTLP resource, and again on each metric data point and event.

When groups change during an open session, data points and events for usage after the session's next silent refresh carry the new groups. The resource keeps the old groups until the developer restarts Claude Code. Group your queries by the attribute on the data point or event rather than the one on the resource.